The cached prefix, the repeated context stored by prompt caching on the Claude API, determines by its size how much a pause costs under the 5-minute setting, since an expired entry has to be written again. Anthropic's triage measurement shows this in its runs with 5% of turns paused. On Claude Sonnet 5 the 5-minute and 1-hour settings tied ($0.69 and $0.70 USD per session), because the randomly chosen pauses fell on small prefixes. On Claude Opus 5.5 the two settings nearly tied.